A travel-itinerary service talks to both Claude and an internal pricing API. To save effort, the developer plans to request one identity token addressed to both and reuse it everywhere.

That shortcut opens a hole in Workload Identity Federation with Idira Secure Workload Access (SWA). The token is a JWT-SVID, a short-lived JWT that the workload exchanges for an Anthropic access token. If it lists the pricing API's audience alongside Anthropic's, the pricing API could present it to Anthropic. The JWT-SVID meant for the Claude API should request `https://api.anthropic.com` and nothing else.

With spiffe-helper, which writes the token to a file, `helper.conf` names that single audience:

```text
jwt_svids = [{
    jwt_audience       = "https://api.anthropic.com"
    jwt_svid_file_name = "token"
}]
```

In Python with the `spiffe` library, the set holds one string:

```python
from spiffe import JwtSource

svid = JwtSource().fetch_svid(audience={"https://api.anthropic.com"})
```